On a new laptop, a developer prepares to run a security check on her team's translation agent, hosted on Claude Managed Agents (beta). Her Claude Code install is several months old, and the machine has no command-line access to the agent's workspace yet.

The check she wants is `/claude-api managed-agents-secure`, a subcommand of the `claude-api` skill bundled with Claude Code that compares an agent's settings with the guide "Secure your Managed Agents deployment". It has two prerequisites.

First, the skill uses the `ant` CLI to read the agent, so that CLI has to be set up beforehand for the workspace the agent belongs to. The CLI quickstart shows how. Second, the subcommand needs a current Claude Code version, so she upgrades:

```bash
claude update
```

With both in place, she runs the subcommand in Claude Code, adding the agent's ID after it.